**Q: Sequential agent workflows: biggest upside, biggest downside?**

A: Anthropic's "Building Effective AI Agents" guide names operational predictability as the key advantage of sequential workflows, which move work between agents along predetermined paths. In practice, a team can map out the entire process flow, estimate execution costs and debug problems by examining specific stages of the workflow. The price of that predictability is flexibility. A sequential workflow is less able to handle edge cases or novel scenarios that don't fit the structure defined ahead of time.